Week Overview Priorities is a list in the briefing guide of the weekly-prep-brief skill, which belongs to the partner-built Common Room plugin. Among the situations it tells Claude to flag at the top of the brief are expansion signals worth raising in the call. The list also names an executive stakeholder or new champion attending the meeting, a champion who recently changed jobs, and competitive signals in the account. A champion is a contact who advocates for the seller inside the account.